**Which failures a commerce-agents host has to catch**

A host application running the anthropics/commerce-agents shopping agent on the Messages API has to catch API errors and stream errors itself, because they propagate out of `ShoppingAgent.stream_turn`; `examples/demo_common/host.py` is the reference for doing so. Three other outcomes are reported within the turn with a plain notice: a turn declined by the model, one beyond the context window, and one that showed nothing. Whether the host or the `shopping_agent_runtime` package emits it, the event is of type `error`.